**Timeline of a run: from query to Word document in the S&P Global tear-sheet skill**

This sequence follows the tear-sheet skill in the S&P Global partner-built plugin (repository anthropics/financial-services), which turns S&P Capital IQ data into a short company summary.

**Step 3, collection.** Under the Intermediate File Rule, all data from the MCP tools is persisted to structured files ahead of document generation. Whatever the audience, `/tmp/tear-sheet/company-profile.txt` receives key-value fields such as name, ticker, sector, market_cap, enterprise_value, stock_price, shares_outstanding and beta. `financials.csv` receives rows in the columns `period,line_item,value,source`.

**Step 3b, Calculate Derived Metrics.** Arithmetic validation is enforced in this dedicated pass. Margin calculations, growth rates, segment totals, percentage columns and valuation cross-checks are all validated before generation begins. Results go to `calculations.csv`, the third file shared by all four audiences. One of the skill's example rows appears here under its header:

```
metric,value,formula,components
net_debt_fy2024,2150,total_debt-cash,"4200-2050"
```

**Step 3c, verification.** Each intermediate file is read and a summary is printed. A missing or empty file that the audience expects produces a warning, and the run continues.

**Step 4, formatting.** Numbers are read from the intermediate files, which are the single source of truth, and conversation context is not relied on for them.

**After rendering, the page budget.** Every audience reference file gives a default page length and a numbered cut order. When the document runs over its target, Claude is instructed to cut in that order as a strict priority stack, removing section 1 completely before touching section 2. Shrinking fonts or margins below the template minimums is not allowed.